**Tracing who proposed an idea and whether it was accepted**

To find out who proposed a change, when, how the wording evolved, and whether it moved forward, a team using Anthropic's AI-native SDLC playbook reads the Git history of its intent home, the shared repository location for proto-specs. Approval rests with the product owner: a merge records acceptance into Stage 2: Design, and a closed review records rejection. The artifact that serves as governance evidence for this step is the committed `intent.md`.